A solo web developer in Riga used the Claude app on the Free plan and wanted more usage than it allowed. He was also curious about Claude Code, and he wondered whether winning a referral giveaway would get him both. The prize in the Claude 4 Invite Contest was four months of the Max plan, valued at $400. As Anthropic described it at the time of the contest, the Max plan put two products in one subscription: the Claude app and Claude Code. It also came with Anthropic's highest individual usage limits and priority access to the most advanced features. That matched both of his wishes. As a Free user over 18 in Latvia, he could enter by sharing his referral link.